**No automatic restart when resuming is impossible**

Will the Claude API regenerate a turn from the start if it can't resume it? It won't. It returns an error, so the client has to read the cause and apply the matching fix. Requests on a message thread may report a `thread_` code, which is fixed by its own steps. The resumption errors of the Resumable Messages beta are 400 `invalid_request_error` responses, and their `resumption_` code is found in `error.details.error_code`.